**I put /recap in the prompt for a cloud scheduled task so I'd get a summary. Claude Code gave me a notice instead. Why?**

The `/recap` command in Claude Code produces a session summary on demand, but it runs only when you ask for it yourself. A prompt sent by a cloud scheduled task doesn't count as you asking, so the result is a notice and no recap.

The same thing happens when `/recap` comes in through a message relayed from a Slack, Teams, or project thread: Claude Code answers with a notice there as well.

To get the summary, enter the command yourself in the session:

```
/recap
```

The output is limited to 400 characters.